Every Friday, the platform engineer at a podcast-hosting company compares screenshots of the Claude organization's security settings review with the previous week's, hoping to spot what changed and who changed it. She would rather be alerted.

Anthropic publishes sample detection rules that alert on changes in an organization's Security posture. They run on the activities that the Compliance API Activity Feed records. Two things have to be in place first: the Compliance API is enabled, and a security information and event management (SIEM) system stores those activities.

Each rule comes as a plain description and a query in no particular query language, so she rewrites it in her SIEM's own syntax. This one catches an attestation (a person's recorded statement about a security control) that ended automatically:

```sql
type == "org_security_control_attestation_updated"
AND action == "lapsed"
```